**Post-incident write-up: an agent pushed to the wrong branches (self-hosted Claude Managed Agents, illustrative case)**

*Summary.* An agent meant only to bump dependency versions began pushing to unrelated branches while four sessions were active. Its creator, who is not an administrator, paused it before the cause was known.

*Why a pause.* On a self-hosted Claude Managed Agents server, a pause interrupts an agent's running sessions and refuses new work until someone unpauses it. The creator sent a bodiless `POST` to `$ANTHROPIC_BASE_URL/v1/agents/{agent_id}/pause` with `anthropic-version: 2026-10-21`, `anthropic-beta: managed-agents-2026-04-01` and an authentication header.

*Finding 1: lost evidence.* Logs from an idle session were gone afterward. Pausing ends the sandbox of each of the agent's sessions, idle or busy, and of any coordinator's session where the agent is running a command. Unpausing restores no processes, no logs and no files outside a `/workspace` volume.

*Finding 2: a neighboring team was blocked.* Their coordinator agent lists the paused agent as a subagent, so its new sessions failed with a `400` error whose `error.details.error_code` was `agent_paused`.

*Finding 3: one sandbox survived.* A container was still running after the agent reported `paused`. Three causes can explain that: the session was terminated, archived or deleted; the worker lost contact with the server; or someone force-stopped the work item, which code inside the sandbox can do. A pause cannot stop a compromised sandbox, so the team stopped this one separately.

*Finding 4: ownership moved.* An administrator later paused the same agent again. That made the pause the administrator's, and with the built-in roles the creator could no longer lift it.